`[system prompt content not shown]` is the text of a marker message in Claude Compliance API local session transcripts (sessions on users' machines, Claude Enterprise organizations only). The request's system prompt is never returned, and this user-role message stands in for it, normally once per session. A session with no available content carries no marker. The marker's relevant fields look like this:

```json
{
  "role": "user",
  "provenance": {
    "type": "synthetic_marker"
  },
  "content": [
    {
      "type": "text",
      "text": "[system prompt content not shown]",
      "truncated": true
    }
  ]
}
```